# Where the server's arguments end in MCP Inspector

The `mcp-inspector` binary is a launcher that hands its arguments to one of three clients: web (the default), CLI (`--cli`) or TUI (`--tui`). When a server is named directly on the command line, which is called an ad-hoc target, the client must decide which arguments are its own and which belong to the server. A bare `--` marks that boundary, and its direction depends on the client.

The web and TUI clients forward whatever follows `--` to the server command:

```bash
mcp-inspector node build/index.js -- --config /etc/myserver.conf --verbose
```

Here the server receives `--config`. With the separator removed, the Inspector would take `--config` as its own flag for a read-only session file.

The CLI reverses the order. The target comes first, and the Inspector's options come after the separator:

```bash
mcp-inspector --cli node build/index.js --config /etc/myserver.conf --verbose -- --method tools/list
```

If `--` is absent, the CLI treats only the leading arguments that do not begin with a dash as the target, so any server that takes flags needs the separator.

The `--method` flag in that command is one of the CLI-only flags that choose what to invoke. The others are `--tool-name`, `--tool-arg`, `--tool-args-json`, `--uri`, `--cursor`, `--prompt-name`, `--prompt-args`, `--event-name`, `--event-arg`, `--log-level`, `--metadata`, `--tool-metadata` and `--rename`. Neither the web client nor the TUI defines them.

Ad-hoc targets also interact with `MCP_CATALOG_PATH`, the environment fallback for `--catalog`, the writable server list. In a shell that exports it, the CLI command above still runs, because the CLI uses the variable only when there is no ad-hoc target. The web command above is rejected, since the web client and TUI apply the variable regardless. Every client ignores it when the Inspector's own `--config` is given.